A dashboard for a team retrospective tool counts every `access_denied` from the Claude login under "users who refused," and the app shows those users a message asking why they changed their minds.

Both the label and the message claim too much. In Sign in with Claude, a Beta Service whose behavior can change, the callback to the app's redirect URI carries `error=access_denied` in two situations: the user declined, or the user can't approve the request. The app should not assume the first.

Whenever `error` is present on a callback, the back end stops and tells the user only that the sign-in didn't complete. That check comes third, after `state` has matched the value in the browser's session and `iss` has matched `https://identity.anthropic.com/users`. The developer renames the metric to "incomplete sign-ins" and replaces the question with "Sign-in didn't complete."